Getting from a long document to a focused prompt for Claude starts before any question is asked, by dividing the document into manageable pieces called chunks. Once a user submits a question, the application works out what the person wants to know, then locates the chunks that best match that need. Finally it builds the prompt to Claude from those chunks alone, leaving the others out. These four stages of splitting, analyzing, finding and including make up Retrieval Augmented Generation (RAG).